**One replica, and we have no room for an extra tunnel client. Is there a way to upgrade on Helm, and will it cause downtime?**

There is a way, and with one replica it does cause an outage. If you must run the Claude Enterprise MCP tunnel stack at the tunnel client limit on Helm, use a strategy that stops an old pod before starting a new one. Add `strategy` under the existing `gateway` key in `values.yaml`, then apply the change:

```yaml
gateway:
  strategy:
    type: RollingUpdate
    rollingUpdate: {maxSurge: 0, maxUnavailable: 1}
```

With this strategy and a single replica, the cluster has no connection during the rollout. If the new pod can't connect, the connection stays down.